**Q: For Claude apps gateway on EKS, do I build the load balancer with `aws elbv2` commands like on Fargate?**

On EKS, an Ingress managed by the AWS Load Balancer Controller provisions the internal Application Load Balancer (ALB), and you configure it through annotations. Four of them set the scheme, target type, certificate and idle timeout:

```yaml
alb.ingress.kubernetes.io/scheme: internal
alb.ingress.kubernetes.io/target-type: ip
alb.ingress.kubernetes.io/certificate-arn: <your-acm-certificate-arn>
alb.ingress.kubernetes.io/load-balancer-attributes: idle_timeout.timeout_seconds=3600
```

Set `certificate-arn` to your ACM certificate. The idle timeout of 3600 seconds leaves a margin above the gateway's streaming keepalive.

These four are not the full set. The same Ingress should also carry the `ip-address-type`, `inbound-cidrs` and `ssl-policy` annotations, which control addressing, the admitted network and the TLS policy.